Nadia works night shifts as a nurse and holds a few crypto assets on Bitpanda. She would like to ask Claude how her holdings look and how her trades have done, and she wonders whether anything connects the assistant to that account.

The Claude plugin marketplace has an entry for this: the Bitpanda Claude Plugin, shown under the tagline "Build with Bitpanda". According to its listing, the plugin provides skills that enable Claude to do five things on Bitpanda: analyse a user's portfolio, monitor live crypto markets, query account data, track asset prices and evaluate trading performance. Nadia's two questions match the first and last of these, portfolio analysis and the evaluation of trading performance. The plugin's page at https://claude.com/marketplace/plugins/bitpanda carries an "Add to Claude" link, which opens in a new tab.